**Looking for the switch that keeps a research agent responsive**

A developer at a market research firm uses Claude Managed Agents to pull large survey exports through a slow tool. She wants analysts to keep chatting with the agent during those pulls, and she is unsure where that behavior gets turned on.

The setting belongs to the session. Async tools, the beta feature that lets the agent keep working and respond to messages while tool calls run, is turned on for one session at the moment it is created. Her request to create the session includes this field:

```json
"async_tools": {"type": "enabled"}
```

Because the choice applies to a single session, she can include the field for sessions that run long exports and omit it for quick question-and-answer sessions. The feature works on select models and requires the beta header `managed-agents-2026-04-01`.